A developer building a recipe app lets users photograph handwritten recipe cards. The app already uses `claude-haiku-5-5` to tidy up typed recipes, and she is searching the model list for a separate picture-reading model to handle the photos.

She can stop searching. Vision, meaning the ability to take images as input, is available on every Claude model, and Claude Platform has no vision-only model to select. The Haiku model that already handles her text can receive the card photos too.

To use it, she keeps her existing model name in the Messages API request and adds the photo to the user message as an `image` content block. Claude works best when images come before text, so the card photo goes first and her transcription instruction follows it.